Authentication is handled on one side of riv2025-long-horizon-coding-agent-demo, an archived Anthropic repository, and left out on the other. Canopy, the app the agent generates, is only a demo, so its API Gateway has no auth. The harness that runs the agent uses AWS IAM everywhere. For GitHub Actions this means OIDC paired with its own IAM role set up in the CDK stack, and for the AgentCore container it means the role named `claude-code-agentcore-role`.